The `/brand-voice:generate-guidelines` command of Tribe AI's Brand Voice plugin for Claude Cowork asks for more than the guideline text. Once the findings are synthesized, it tells Claude to assign a confidence score to each section of the guidelines. For any ambiguity, Claude is to surface open questions together with agent recommendations. The command also has Claude present the key findings and offer next steps.